On a new laptop, a contractor named Fatima copies over her Claude Code configuration, including an automatic call to an issue tracker's MCP server after edits. The server needs an OAuth sign-in that she hasn't completed on this machine. The call fails, and no sign-in prompt ever appears.

The automatic call is an MCP tool hook (`"type": "mcp_tool"`), and such a hook doesn't start an OAuth flow. Fatima has to authenticate the server from `/mcp` in Claude Code first.

She may also see a server listed with the `cached` status. A server in that state connects when the hook calls its tool. If the server isn't connected at that point, the hook fails, so finishing the sign-in from `/mcp` ahead of time is the step to take before relying on the hook.